A translation agency closed its old Anthropic organization last year and started a fresh one. Now activation of an Amazon S3 bucket for its terminology assistant fails, in the AWS account the agency has always used.

With customer-owned storage in Enterprise Frontier Safeguards (in beta), the Admin API activate request can return `failed_checks` holding a single object whose `check` is `already_registered`. Either another Anthropic organization has used part of this setup, or the bucket name is in use in a different AWS account. Deleting an organization doesn't necessarily clear this: its External Storage, meaning its registered bucket, can still count as a use.

The agency doesn't have to give up the AWS account because another organization used it. The developer checks that Anthropic's setup file for this particular bucket was the one deployed, and then calls activate again.